**Q: I assume that picking "non-lawyer" during litigation-legal setup locks me out of drafting and review. True?**

It doesn't. For non-lawyer users, the cold-start-interview skill of the litigation-legal plugin (anthropics/claude-for-legal) has Claude explain that every feature remains available: research, review, drafting and tracking. One thing that changes is the framing. Outputs are presented as research for attorney review rather than as verdicts. Instead of "GREEN — sign it," the user gets "here's what I found and here are the questions to ask before you sign." The skill has Claude give this explanation once, during setup, and not repeat it on every output.